**What's the "Your plugins" section on Claude's Plugins page? Only things I installed myself?**

It covers more than that. Your plugins also includes plugins from your organization and plugins that someone has shared with you. The section sits above the plugins you can browse, so it comes first when you open the page.

The Plugins page is the single place in Claude for plugins, skills, and connectors, on the web and in the Claude Desktop app. It is available now on Free, Pro, Max, and Ultra plans, starts rolling out to Team plans on November 30, 2026, and reaches Enterprise plans in the following weeks.